A row on a patent chart that turns on how a disputed term is construed has to name two readings: the one it assumes and the one that defeats the mapping. A mapping under the doctrine of equivalents (DOE) cannot be treated as the same as a literal mapping, and each such element carries flags for prosecution history estoppel and dedication-to-the-public risk. Induced and contributory infringement may not be folded into rows for direct infringement. These requirements are guardrails that Claude is given in the patent mode of `/claim-chart`, in Anthropic's claude-for-legal repository.